Two documents in a local historian's collection disagree about the same bridge, one giving a vague period and the other a precise claim. His current script just keeps whichever description it read first. He needs a rule for conflicts when many documents are merged into one description.

The Claude Cookbook knowledge graph guide handles this inside its entity summarization prompt, which pools every excerpt about an entity and sends it to `claude-sonnet-5-5` through the Python SDK. The relevant instruction reads:

```text
Write a 2-3 paragraph factual summary synthesized from the excerpts, resolving any contradictions by preferring the most specific claim.
```

The historian can reuse that sentence as written. The guide assigns summarization to Sonnet rather than to its extraction model, `claude-haiku-5-5`, because this step requires weighing conflicting evidence across documents. The same prompt also forbids inventing facts that the excerpts do not support.